**We've only hooked up some of our tools so far. If I run `/brief` and, say, our calendar isn't connected, how would I know it got left out?**

The brief should tell you. Across its daily, topic and incident modes, the `/brief` skill in Anthropic's legal plugin tells Claude to note unavailable sources prominently so that you know what was not checked.

Each template has a place for this. The daily brief ends with "Sources Not Available", for sources that were not connected or returned errors. The topic brief has "Gaps", covering missing information and unavailable sources. The incident brief ends with "Sources Checked", which says what was searched and what was not available.